What sold best, and how did one month compare with another? Etsy sellers who ask these questions, or who want an order report, are served by a skill in the Order Management for Etsy plugin for Claude. For a given month it reports order count, items, order value, top products, options and countries. The skill is called month-summary.